Hana, a backend engineer at a logistics company, has hand-edited a class in a PHP client library and plans to send the fix upstream. A colleague warns her that much of the library is produced by a program, and she wonders whether her edit will be wiped out the next time that program runs.

For the Anthropic SDK for PHP (GitHub repository anthropics/anthropic-sdk-php), CONTRIBUTING.md addresses this. Most of the SDK is generated code, meaning that a generator writes it. Manual modifications are persisted between generations, so Hana's edit is kept when the code is generated again.

The guide attaches a warning: such modifications may result in merge conflicts between manual patches and changes from the generator. Hana's patch can therefore survive regeneration and still collide with something the generator changes later.